**I've gone through the file side of the HighQ connector for Claude. What does it expose for sites and people?**

Five tools in the HighQ plugin for Claude cover sites and users. On the site side there are `get_site`, `list_sites` and `list_sitepurposes`; note that `sitepurposes` is written as one word, with no underscore in the middle. For people there are two tools, `list_site_users` and `list_users`. All five are get or list operations, consistent with the plugin's read-only access, which its marketplace listing says always follows your existing HighQ permissions.